**What makes Claude Code different from pasting code into a chatbot?**

*Honestly, I thought it was the same chat assistant, just in a terminal. People keep calling it "agentic" and I assumed that was marketing.*

The word describes a real difference in workflow. In agentic coding, the AI reads files, runs commands, and makes changes autonomously. Meanwhile you can watch it, redirect it, or step away. A chat-based assistant, by contrast, only responds with text, and applying that text to your project is left to you.

Claude Code counts as agentic because it has tools that let it act and not merely advise. Ask it to fix a bug, for example, and it can read the relevant files, run commands, and make the change itself.